The operator of a 3D-print farm pasted a printer-fleet password into turn six of a long chat with a job-queue assistant on the Claude API. The developer has blanked that one message and wonders whether the cleanup is finished.

Removing a secret, or personal data that must be deleted, takes two steps. First, take it out of every message and summary that holds it, and out of `system` and `tools`. If a compaction block contains it, delete that block and start from a summary the developer writes.

Second, delete every `thinking` and `redacted_thinking` block after the first place the text appeared, here everything after turn six. Had the password been in `system` or `tools`, all of them would go. Each block can repeat the text, and the `"drop_block"` setting leaves the blocks stored. Safety and privacy come before preserving thinking.